**`tag_session()` validation and errors (Python Agent SDK)**

`tag_session()` in the Python Agent SDK, which sets a tag on a session, applies Unicode sanitization to the tag string before storing it. Two exception types can come out of the call. `ValueError` is raised when `session_id` is not a valid UUID, and also when the tag turns out empty after sanitization. `FileNotFoundError` is raised when the session cannot be found.

```python
from claude_agent_sdk import tag_session

try:
    tag_session("550e8400-e29b-41d4-a716-446655440000", "needs-review")
except ValueError:
    print("Invalid session UUID or empty tag")
except FileNotFoundError:
    print("Session not found")
```